# How to create a memory store and work with its memories in Go

These steps use the Anthropic Go SDK. A memory store is the container resource, handled by the beta service `client.Beta.MemoryStores`. That service has `New`, `Get`, `Update`, `List`, `Delete` and `Archive`, along with two sub-services named `Memories` and `MemoryVersions`.

1. **Create the store.** `New` needs no ID argument. It sends POST /v1/memory_stores and returns `*anthropic.BetaManagedAgentsMemoryStore`.

```go
// storeParams is an anthropic.BetaMemoryStoreNewParams
store, err := client.Beta.MemoryStores.New(ctx, storeParams)
```

2. **Look the store up later.** `Get` reads /v1/memory_stores/{memory_store_id} with GET, and `Update` changes it with POST. Both return the same store type, as does `Archive`. To see your stores, call `List` (GET /v1/memory_stores), which returns `*pagination.PageCursor[anthropic.BetaManagedAgentsMemoryStore]`.

3. **Add a memory.** Switch to the `Memories` sub-service and pass the store's ID. The request is POST /v1/memory_stores/{memory_store_id}/memories, and `List` reads the same path with GET, also by store ID.

```go
// memParams is an anthropic.BetaMemoryStoreMemoryNewParams
mem, err := client.Beta.MemoryStores.Memories.New(ctx, memoryStoreID, memParams)
```

4. **Read, change or remove that memory.** From here the string argument is the memory's own ID. `Get`, `Update` and `Delete` use GET, POST and DELETE on /v1/memory_stores/{memory_store_id}/memories/{memory_id}.

```go
mem, err = client.Beta.MemoryStores.Memories.Update(ctx, memoryID, updateParams)
deleted, err := client.Beta.MemoryStores.Memories.Delete(ctx, memoryID, deleteParams)
```

The params types are `anthropic.BetaMemoryStoreMemoryUpdateParams` and `anthropic.BetaMemoryStoreMemoryDeleteParams`. After `New`, `Get` or `Update`, `mem` holds an `*anthropic.BetaManagedAgentsMemory`. The variable `deleted` holds an `*anthropic.BetaManagedAgentsDeletedMemory`.